**An SDK agent that stops before editing the code**

Suppose a Claude Agent SDK agent runs `npm test` on its first pass through the loop, reads `auth.ts` and `auth.test.ts` on its second, and would call `Edit` on its third, but halts with the file unchanged. Each pass counts as a turn, and a cap of two turns is used up by testing and reading. The setting that produces this outcome is a value of 2 for `max_turns` / `maxTurns`:

```
max_turns=2
```